**The abbreviation list in the clinical-trial-protocol skill**

The clinical-trial-protocol skill in Anthropic's anthropics/healthcare GitHub repository drafts preliminary protocols for drug and device trials. Its Step 4 (`04-protocol-operations`) tells Claude to write Section 10.14, Abbreviations, in about 30 lines. The list is alphabetical, covers every abbreviation used in the protocol, and follows the format "Abbreviation | Full Term". The skill supplies an example list, but the final list must be specific to the protocol being drafted.

Regulatory entries in the example include IDE (Investigational Device Exemption), IND (Investigational New Drug), PMA (Premarket Approval), IFU (Instructions for Use), CFR (Code of Federal Regulations), GCP (Good Clinical Practice), ICH (International Council for Harmonisation), IRB (Institutional Review Board), ICF (Informed Consent Form) and HIPAA (Health Insurance Portability and Accountability Act).

Safety entries include AE (Adverse Event), SAE (Serious Adverse Event), SUSAR (Suspected Unexpected Serious Adverse Reaction), CTCAE (Common Terminology Criteria for Adverse Events), MedDRA (Medical Dictionary for Regulatory Activities), SOC (System Organ Class), DSMB (Data Safety Monitoring Board), ULN (Upper Limit of Normal) and WOCBP (Women of Childbearing Potential).

Among the clinical, laboratory and data entries are ALT (Alanine Aminotransferase), AST (Aspartate Aminotransferase), ANC (Absolute Neutrophil Count), CrCl (Creatinine Clearance), LVEF (Left Ventricular Ejection Fraction), QTc (Corrected QT Interval), PK (Pharmacokinetics), PD (Pharmacodynamics), CRF (Case Report Form), eCRF (Electronic Case Report Form) and EDC (Electronic Data Capture).

These groupings help with study, but the protocol itself presents one alphabetical list, so AE and ALT sit near the top and WOCBP near the bottom.